**I copied an old Go snippet that caps reasoning at a token count and pointed it at Claude Fable 5.2. It gets a 400. Is my number wrong?**

No number will work there. `ThinkingConfigParamOfEnabled(budgetTokens)`, the Anthropic Go SDK's fixed thinking budget, is removed on Fable 5/5.1/5.2, Mythos 5/5.1/5.2, Opus 4.7+ and Sonnet 5+, a group that includes Claude Opus 5.5, Claude Opus 5.6 and Claude Sonnet 5.6. Sending it to any of them fails with a 400. These models use adaptive thinking, in which Claude decides when and how much to reason:

```go
adaptive := anthropic.ThinkingConfigAdaptiveParam{Display: anthropic.ThinkingConfigAdaptiveDisplaySummarized}
// inside anthropic.MessageNewParams:
Thinking: anthropic.ThinkingConfigParamUnion{OfAdaptive: &adaptive},
```

To balance cost against quality, combine it with the `effort` parameter.